Excel, Outlook, PowerPoint and Word activity is reported one application at a time in a Claude Enterprise organization's per-user analytics. Each application gets `message_count`, `distinct_session_count`, `skills_used_count`, `distinct_skills_used_count`, `connectors_used_count` and `distinct_connectors_used_count`, under the keys `excel`, `outlook`, `powerpoint` and `word`. The data comes from List User Activity in the Claude API (`GET /v1/organizations/analytics/users`, requiring the `read:analytics` scope), where those four keys are nested inside the row's `office_metrics` object.